**Enforcement of preserved thinking by model and platform**

Whether an edited conversation history produces an error from Claude depends on the model, on one request field and, in some cases, on the platform. The mechanism is preserved thinking: the API compares a replayed `thinking` block with the `system` prompt, `tools` and earlier messages it was produced under, and an enforced mismatch returns a 400 by default.

Models fall into four groups. Those without preserved thinking skip the check entirely. Claude Fable 5.2, Claude Mythos 5.2 and the 5.6 models enforce it for all accounts, with no mode that merely records failures. Claude Mythos 5.1 enforces it by default.

The fourth group is Claude Fable 5.1, Claude Opus 5.5, Claude Sonnet 5.5 and Claude Haiku 5.5. When a request to one of these leaves `prefix_mismatch_behavior` unset and fails the check, a 400 is possible but not certain, and the outcome of one request says nothing about the next. Setting the field opts the request in to enforcement. Anthropic's advice is to keep the history append-only or set the field, and failing that, to write code that copes with both an error and a success.

For that same group with the field unset, Amazon Bedrock and Google Cloud Vertex AI add a date rule. Accounts and projects whose first use of Claude there fell on or after August 31, 2026 get the 400. Older ones might or might not.

Platform matters in a second way. The Claude API, Claude Platform on AWS, Amazon Bedrock, Google Cloud Vertex AI and Microsoft Foundry do not accept betas in the same manner, although the preserved-thinking beta names are identical wherever they are offered. A migration therefore begins by identifying both the target platform and the target model, and by checking that platform's documentation.